A first launch without cached server-managed settings gives Claude Code a short window to get the organization's policy from Anthropic. When the developer signs in at startup, as on a first run or after `/logout`, Claude Code waits up to five seconds for the fetch and then opens the session. Settings that need security approval apply once the developer approves them. The developer might begin working while the fetch continues, before restrictions take effect. Anthropic's usual requirement for settings before a session on saved Team or Enterprise logins takes precedence over this behavior.